**Subagents in the Claude Agent SDK: three benefits**

Subagents are agents to which a main Claude Agent SDK agent delegates work through the Agent tool (named `Task` before claude-agent-sdk 0.2). They bring three benefits. The first is specialization: each subagent is an expert in its domain. The second is separate context: each one has its own conversation history and tools. The third is parallelization: multiple subagents can work simultaneously on different aspects of a task. In the Claude Cookbook's Python chief of staff example, the financial-analyst subagent is the specialist for financial questions.